**Q: I remember the early Anthropic Java SDK being rigid about request bodies: no nulls, no custom JSON. Wasn't that true for the whole alpha period?**

It was not. Version 0.1.0-alpha.7 of the Anthropic Java SDK, released on 2025-01-14, loosened request building in three ways while the SDK was still in alpha. First, it allowed passing null or an optional value for nullable fields. Second, it allowed setting arbitrary JSON for top-level body params, meaning the parameters at the outermost level of the request body. Third, it exposed getters for the `JsonField` of body params. If your memory comes from December 2024 builds such as 0.1.0-alpha.1 or 0.1.0-alpha.3, those predate these changes.